**On my Mac, can I make Claude Code check with me before a command writes to a public repo? We use GitLab and Forgejo, so a GitHub-only rule won't help.**

The `WriteToRepository` permission rule does this. Claude Code 2.1.361 (January 6, 2027) added it for the macOS sandbox, and it reaches beyond GitHub: it covers what commands write to GitHub, GitLab, Bitbucket, Gitea and Forgejo. You can use it in two ways, either to have Claude Code ask before such a write or to deny the write. For public repositories, the rule looks like this:

```
WriteToRepository(*, visibility:public)
```

Since you want a prompt, use it as an ask rule; use it as a deny rule if those writes should be refused. Note the platform condition: the rule was added for the macOS sandbox.